Work that is not interactive can wait in an async queue, and on the Claude API that costs less: the Claude Cookbook's cost optimization notebook, using its August 9, 2026 price snapshot, multiplies the standard cost by 0.5 for such requests. The feature that provides the queue is the Batch API. In Python, the notebook's `usage_cost()` helper, which converts a response's `usage` token counts to dollars, applies the halving through a flag:

```python
usage_cost(usage, model="claude-opus-5", batch=True)
```